Sana administers servers for a law firm's IT group. A meeting-capture program that a vendor delivered prints a graphics complaint at startup:

```
libGL error: MESA-LOADER: failed to open swrast
```

The program uses the Zoom Meeting SDK on Linux. The partner-built Zoom plugin in anthropics/knowledge-work-plugins covers this message in its Meeting SDK Linux reference under "libGL Error (Mesa)", and its fix is to install Mesa packages. The command depends on the distribution:

```bash
# Ubuntu
apt-get install mesa-libGL mesa-dri-drivers

# CentOS
yum install mesa-libGL mesa-libGL-devel mesa-dri-drivers
```

Both lists contain `mesa-libGL` and `mesa-dri-drivers`, and the CentOS command adds `mesa-libGL-devel`. Sana's servers run CentOS, so she uses the `yum` line with all three packages. A colleague who tests on Ubuntu would use the `apt-get` line with two.